A yoga studio's Ruby app writes class descriptions with Claude through a gateway. The app still points at the gateway's `http` address, which bounces callers to `https` on the same host. This worked for months. After an SDK upgrade, the gateway reports that requests arrive with no key.

When the Anthropic Ruby SDK follows a redirect to another origin, it drops the `Authorization` header. A jump from `http` to `https` counts as another origin even when the host is unchanged. On API version `2026-10-21`, the key from `api_key:` or `ANTHROPIC_API_KEY` travels as `Authorization: Bearer <key>` instead of in `X-Api-Key`, so the key is now lost at that redirect too.

The studio can avoid the loss by pointing the app straight at the `https` address, so that no redirect occurs. The gateway also has to read the key from `Authorization`.